**Host and sandbox compared in the claude-quickstarts Daytona demo**

The demo at `managed-agents/self-hosted-sandboxes/daytona/` in anthropics/claude-quickstarts splits its work between a host, which receives a webhook, and Daytona sandboxes, one for each managed-agent session.

| | Host | Sandbox |
|---|---|---|
| Program | `daytona_webhook.py` | `sandbox_runner.py` |
| Anthropic credential for work | The environment key | The work item's per-session `secret` |
| Where it is read | `ANTHROPIC_ENVIRONMENT_KEY` | `ANTHROPIC_WORK_SECRET` |
| Needs `standardwebhooks` | Yes | No |
| Output | uvicorn's output | `/tmp/runner.log` |

The host is installed and launched like this:

```sh
pip install fastapi uvicorn daytona-sdk standardwebhooks 'anthropic>=2.0.0,<3'
uvicorn daytona_webhook:app --host 0.0.0.0 --port 8080
```

Before launch it needs five exported variables: `DAYTONA_API_KEY`, `DAYTONA_API_URL`, `ANTHROPIC_ENVIRONMENT_ID`, `ANTHROPIC_ENVIRONMENT_KEY` and `ANTHROPIC_WEBHOOK_SECRET`. The `standardwebhooks` package is there because it backs `client.beta.webhooks.unwrap()`.

On the other side, the sandbox is a full Linux container, which lets the default tools (`bash`, `read`, `write`, `edit`, `glob`, `grep`) run as they are. Its runner is the same file as the one in the `modal/` demo. It decodes the sessions token from the work secret, uses the token to build a client, and calls `handle_item()`.

The credentials differ because of what the agent can do. With arbitrary bash at hand, the agent can read everything the sandbox holds, so the environment key stays on the host. The token that does enter the sandbox is scoped to one session and, if leaked, cannot claim the work of another.